Giving a Claude Tag bundle a new target means sending a POST request to /v1/organizations/claude_tag/bundles/{bundle_id}/targets, with `{bundle_id}` replaced by the ID of the bundle in question. The Anthropic Python SDK turns the response into a `BetaClaudeTagBundleTarget` object. The call that performs this is the beta `create` method on the bundle's `targets` resource, written in full as `client.beta.organization.claude_tag.bundles.targets.create(bundle_id, **params)`.

```python
# client: SDK client; params: request parameters
targets = client.beta.organization.claude_tag.bundles.targets
new_target = targets.create(bundle_id, **params)  # BetaClaudeTagBundleTarget
```